An engineer wants to change how an ad tool's command line behaves and test her build against a server running on her own machine rather than production.

For the QuickDesign CLI, she clones the repository, installs, builds and links it; `npm link` puts `quickdesign` on PATH. Two environment variables then point it at a local BFF, the backend the CLI talks to: `QUICKDESIGN_BASE_URL` overrides the API address, and `QUICKDESIGN_TOKEN` holds a local Supabase JWT (login token).

```bash
git clone https://github.com/ottasilver/quickdesign-cli
cd quickdesign-cli
npm install
npm run build
npm link

export QUICKDESIGN_BASE_URL=http://localhost:3001
export QUICKDESIGN_TOKEN="<your local supabase jwt>"

quickdesign whoami
```

The final `whoami` shows the active user, token expiry and a live ping.